# Design note: where the `ant` CLI sends Amazon Bedrock traffic

When `ant`, the official Claude Platform CLI, is configured for Amazon Bedrock, it divides its commands between two URLs. In both, `{region}` is the region named with `--bedrock-region` or `ANTHROPIC_BEDROCK_REGION`.

| Commands | Destination |
|---|---|
| `beta:bedrock:*`, such as `ant beta:bedrock:agents list` | `https://bedrock.{region}.amazonaws.com/anthropic` |
| Other commands | `https://bedrock-runtime.{region}.amazonaws.com` |

The runtime URL serves `ant messages create`, and there the `--model` value is a Bedrock model ID, for example `us.anthropic.claude-sonnet-5-6`.

The `beta:bedrock:*` family is restricted to Bedrock. If different credentials are active, these commands name them and stop before anything is sent. The only exception is `--base-url` passed on the command line, with credentials that are sent there.

## General settings that are dropped or kept

AWS credentials travel only to Bedrock. For that reason, the CLI doesn't use `--base-url` or `ANTHROPIC_BASE_URL` while Bedrock is in use. It doesn't apply `ANTHROPIC_CUSTOM_HEADERS` either. The workspace setting is kept: a value given through `--workspace-id` or `ANTHROPIC_WORKSPACE_ID` still goes out as the `anthropic-workspace-id` header.

## Overriding the destination

Bedrock has a dedicated override, `--bedrock-base-url`, with `ANTHROPIC_BEDROCK_BASE_URL` as its environment variable. Two properties matter when you choose its value. First, one URL takes the place of both rows in the table. Second, the CLI uses the value exactly as written, so you must include the `/anthropic` path yourself if the `beta:bedrock:*` commands need it at the new address.